**Progress messages from a subtitle renderer**

A film subtitling service has a long rendering script, and its author wants it to report progress by posting messages to the session. The same `limited` cloud sandbox also hosts a self-hosted worker that executes the studio's timing tool. The product is built on Claude Managed Agents (beta, header `managed-agents-2026-04-01`).

One restriction catches both pieces. Sending session events from a `limited` cloud sandbox fails with 400 for a key from the session's organization, and with 400 or 403 for another organization's key, in stages from December 14, 2026. The worker is affected because it delivers its tool results as session events, so those deliveries fail in the same way.

Both the code that sends events and the worker need to run somewhere other than the `limited` sandbox, and moving them shouldn't wait for the first failure.